A gardening-advice app keeps a config file that maps each feature to a Claude model. Its developer wants a startup check that flags any model for which the API can't automatically reroute a declined request.

The check needs the model list for server-side fallback, which retries refused requests on another model. It is in beta on the Messages API, on the Claude API and Claude Models on Google Cloud (Anthropic managed), with the `server-side-fallback-2026-07-01` beta. Ten models are listed: Claude Fable 5, 5.1 and 5.2, Claude Mythos 5.1 and 5.2, Claude Opus 5, 5.5 and 5.6, and Claude Sonnet 5.5 and 5.6.

```python
SUPPORTED = {
    "claude-fable-5", "claude-fable-5-1", "claude-fable-5-2",
    "claude-mythos-5-1", "claude-mythos-5-2",
    "claude-opus-5", "claude-opus-5-5", "claude-opus-5-6",
    "claude-sonnet-5-5", "claude-sonnet-5-6",
}
```

Features on one of these models can send `fallbacks`. For a model outside this Python set, the app can use client-side fallback, where the SDK performs the retry.